**Q: Prereqs for running the Claude Cookbook summarization notebook?**

Two things: a Claude API key and a set of Python packages. The guide, "Summarization with Claude" (August 7, 2024), installs everything with one line:

```python
%pip install anthropic pypdf pandas matplotlib numpy rouge-score nltk seaborn --quiet
```

That's eight packages. `anthropic` is the Python SDK used to create the client that calls Claude, and `pypdf` extracts text from the sample PDF. The setup code then imports `re`, `anthropic`, `matplotlib.pyplot`, `numpy`, `pandas` and `seaborn`. Your key goes to the client through `anthropic.Anthropic(api_key=api_key)`. If you plan to load the key from a `.env` file with `load_dotenv()`, note that the install line above doesn't include a package for `dotenv`.